**Three possibilities behind a database failure**

A developer at a community library is testing an interlibrary-loan agent on the self-hosted Claude Managed Agents Docker Compose stack, which stores its data in PostgreSQL. The readiness check answers `not_ready`, and the `database` check has the state `failed`. He is tempted to wipe everything and reinstall.

The failure has two listed meanings. The database may have rejected the server's login, for instance because the password is wrong. Or a connection that was already open may have broken. The server log tells them apart:

```bash
docker compose logs -f cma-server
```

He follows the output and looks for either a rejected login or a broken connection. Should the log show neither one, the next thing to check is whether the server can reach the database at all.